**Q: If I make a "personal key" in the Claude Console, whose permissions does it get? Mine, or something I configure separately?**

It gets yours. Personal keys became available in the Claude Console on August 27, 2026, and each one acts as the user who created it, with that user's permissions. A request made with your personal key is made as you.

The key is also tied to your membership. Once you leave the organization, it stops working. That suits scripts and experiments that are your own. For something that has to outlast your time in the organization, the Console added service account keys on the same date, and those follow a service account instead of a person.